**Q: I opened our MCP tunnel's page in claude.ai to remove it, and there's no Connect tokens section. Am I looking in the wrong place?**

You're likely in the right place, but looking at a research preview tunnel. The claude.ai page for a research preview MCP tunnel has one of these signs:

- It displays a **Beta** badge.
- It displays **Beta token**.
- It lacks a **Connect tokens** section.

The missing section you describe matches the third sign. Before you start the Claude Enterprise tunnel removal steps, read the "Upgrading from research preview" guidance, which is the required first read for anyone who already has a research preview tunnel in claude.ai.